Stacking a night's telescope exposures is slow, and an astronomy club's imaging helper sits idle until the job ends. When the result finally arrives, the whole long prompt is processed again with no cache hit.

The helper uses async tools on the Claude Messages API. Claude called the wait tool, and the application holds that call unanswered while no request is open. A wait that outlasts the prompt cache's lifetime loses the cache.

To keep it, take the previous request, meaning the one that Claude answered with the wait call, and send it again with `max_tokens: 0` before the cache expires. Then answer the wait call and deliver the stacking result once the job is done. Some requests can't use `max_tokens: 0`, so confirm in the prompt caching rules that yours isn't one of them before relying on this.